At three in the morning, a junior engineer at a video streaming startup is paged about a cluster of related warnings. He cannot tell whether to wake the team, add the warnings to an outage already in progress, or go back to sleep.

The alert-triage skill in the Rootly plugin for Claude is meant for pages and alerts like these. It assesses a Rootly alert or alert group and recommends one of four outcomes: opening an incident, attaching the alert to an existing incident, waiting with a clear recheck condition, or dismissing verified noise. The qualifiers matter for his decision. A recommendation to wait comes with a condition for looking again, and dismissal applies to noise that has been verified. The plugin's `/alert` slash command is an alias for alert-triage, so he can reach the skill that way.